# Scenario: removing an outdated spec from a claude.ai project

A product team at a Claude Enterprise organization added an old specification, a Word file, to a classic project and wants it gone. An administrator with explicit authorization handles it through the Compliance API.

She starts by listing the project's attachments:

```bash
curl --fail-with-body -sS -G \
  "https://api.anthropic.com/v1/compliance/apps/projects/{project_id}/attachments" \
  -H "x-api-key: $ANTHROPIC_COMPLIANCE_ACCESS_KEY" \
  -H "anthropic-version: 2026-10-21"
```

That request yields one page. The spec isn't on it and `has_more` is `true`, so she repeats the call with the `next_page` token as the `page` parameter. Listing is complete when `has_more` is `false`, and a last page carries `"next_page": null`.

The spec appears with `"type": "project_doc"` and `"mime_type": "text/plain"`. She had expected a `project_file`, but claude.ai converted the Word file to text when it was added, which makes it a project document. All `project_doc` entries are `text/plain`.

The `type` value settles her next two calls:

| `type` | To read the content | To delete it |
| --- | --- | --- |
| `project_file` (PDF, image, spreadsheet or similar upload) | Download file content | Delete file, which also handles chat files |
| `project_doc` (plain-text document) | Get project document content | Delete project document, one document by ID |

She reads the text with Get project document content to confirm that it's the right spec, since the delete is permanent. She then calls Delete project document with a Compliance Access Key that has `delete:compliance_user_data`. The request is a `DELETE` with the same two headers shown above. The chat, file, project document and project delete endpoints share that pattern and differ only in URL.